A scheduled shortcut or classic side panel chat in Claude in Chrome, an edit through the Google Docs, Google Sheets, or Google Slides add-ins, and work in the Claude Science desktop app have beta coverage under one Compliance API category. Stable coverage in that category goes to Cowork in Claude Desktop, Claude Code (terminal, Claude Desktop, IDE extension), and Claude for Microsoft 365 (Excel, PowerPoint, Word, Outlook). What they share is running on users' machines under a Claude Enterprise sign-in, which makes them local sessions.